**SharePoint lists and page publishing** and **Sharing links** were added to the **Microsoft 365** card under **Config > Integrations** in Claude for Government release 2026.12.09.1. Both were off by default. Claude Desktop 18.57950 and earlier versions don't have these tools.